**Renaming a C# tool: how many places?**

*Product wants `get_weather` renamed to `get_forecast` in our Claude C# SDK code. One-line change?*

Plan on two lines. The documented pattern for the C# tool runner (beta) states a tool's name on the outer `BetaRunnableTool` and repeats it on the `BetaTool` assigned to `Definition`, where it sits alongside `Description` and `InputSchema`. Both `Name` properties hold the same value, so update them together:

```csharp
var getForecastTool = new BetaRunnableTool
{
    Name = "get_forecast",
    Definition = new BetaTool
    {
        Name = "get_forecast",
        Description = "Get the forecast for a given location.",
        InputSchema = forecastSchema,
    },
    Run = (toolUse, _) =>
        Task.FromResult<BetaToolResultBlockParamContent>("20°C, sunny"),
};
```

Here `forecastSchema` stands for your existing `InputSchema` object, which describes the tool's parameters.